# Decision Guide: Placing a General, Auth or Session Error in the Zoom Video SDK for Linux

`ZoomVideoSDKErrors` is the error enum of the Zoom Video SDK for Linux. It is the first argument of the delegate callback `onError(ZoomVideoSDKErrors errorCode, int detailErrorCode)`. The Linux API reference in the Zoom plugin (anthropics/knowledge-work-plugins) groups its values by number, so the size of a code shows which group to check. Every name below carries the prefix `ZoomVideoSDKErrors_`.

**Is the code 0?** That is `Success`.

**Is it between 1 and 10, or exactly 100?** It is a general code. In order from 1 to 10, these are `Wrong_Usage`, `Internal_Error`, `Uninitialize`, `Memory_Error`, `Load_Module_Error`, `UnLoad_Module_Error`, `Invalid_Parameter`, `Call_Too_Frequently`, `No_Impl` and `Dont_Support_Feature`. The value 100 is `Unknown`.

**Is it between 1001 and 1005?** It belongs to the authentication group, labelled 1000+.

| Code | Name |
|---|---|
| 1001 | `Auth_Error` |
| 1002 | `Auth_Empty_Key_or_Secret` |
| 1003 | `Auth_Wrong_Key_or_Secret` |
| 1004 | `Auth_DoesNot_Support_SDK` |
| 1005 | `Auth_Disable_SDK` |

**Is it between 3001 and 3011?** It is a session error, from the group labelled 3000+.

| Code | Name |
|---|---|
| 3001 | `Session_Join_Failed` |
| 3002 | `Session_No_Rights` |
| 3003 | `Session_Already_In_Progress` |
| 3004 | `Session_Dont_Support_SessionType` |
| 3005 | `Session_Reconnecting` |
| 3006 | `Session_Disconnecting` |
| 3007 | `Session_Not_Started` |
| 3008 | `Session_Need_Password` |
| 3009 | `Session_Password_Wrong` |
| 3010 | `Session_Remote_DB_Error` |
| 3011 | `Session_Invalid_Param` |

Two similar names sit in different groups: the general `Invalid_Parameter` is 7, while `Session_Invalid_Param` is 3011. Codes from 4001 upward belong to other groups, such as audio, video and share errors.